The hook example in the plugin-settings skill, part of the plugin-dev toolkit for Claude Code plugins, uses `sed` to extract the YAML frontmatter from a `.local.md` settings file. The command selects the range of lines between the `---` markers, deletes the marker lines, and prints what is left. Its output is saved in the bash variable `FRONTMATTER`.

```bash
# Read settings
FRONTMATTER=$(sed -n '/^---$/,/^---$/{ /^---$/d; p; }' ".claude/my-plugin.local.md")
```